**Q: The Console's create dialog shows two storage pickers. My plan was the customer's bucket for one and ours for the other. Reasonable?**

Choose the customer's bucket for both. In a Claude Platform workspace that uses Enterprise Frontier Safeguards (EFS) and is linked to a customer with their own bucket, the registered bucket fills both storage settings in the Claude Console. The Admin API equivalents are `safeguards_storage` and `transcripts_storage`, and each one gets that same bucket.

Two cautions apply before you attach it. The bucket is tied to your Anthropic organization from its first successful attach. Also, during the beta, talk to your Anthropic account team first, because the attach can affect whether Transcripts and Safety Cases arrive in your organization's buckets, including your own.